Answering solely from developer-controlled sources, checking each reply against them, and declining all other requests: a Claude-based tool for one field or for a customer's company documents needs all three to be non-promptable on Claude Platform. A gardening advice tool that takes freely worded questions and shows Claude's answers as written is promptable, despite covering a single field. These rules apply to the product type called a domain or company-data assistant.